"This is a beta tunnel" is a banner that can appear on a Claude Enterprise MCP tunnel's page in claude.ai, under **Organization settings > Tunnels**. It identifies a tunnel that runs Helm chart 2 or an earlier chart, or one that runs the Docker Compose file from the research preview. A tunnel with this banner can't be upgraded in place. Its migration path is to replace the tunnel.